**Q: We have a few AI agents working alongside our engineers. Is writing down who does what worth the effort?**

One Anthropic engineering team found that it was. In "Building effective human-agent teams" (June 24, 2026), Kristen Swanson of Anthropic's Education team describes how it created rosters that codify human and agent roles. Specific roles helped humans track where responsibility lay, both for individual tasks and for the team's whole set of responsibilities. Defining an agent's role in a skill file made specialization easy and let people across the company quickly stand up other agents of the same type. When projects grew more complex, the team added agents for new areas, such as a release manager agent to deal with new software releases.